The operations dashboard for a tabletop role-playing narrator has a panel showing which model handled each compaction of a long game session and how many tokens it used. The query behind it dates from the early release of Claude's trace export and reads both values from the compaction's own record.

That query should be migrated now that OpenTelemetry export from the Claude API is past its beta. A span is one record in a trace, and spans nest under one another. A compaction appears as an `anthropic.compaction` span, with `anthropic.model_request` spans under it. The model and the token usage of a compaction are read from those `anthropic.model_request` spans.

Rewrite the panel's query in two steps: find the `anthropic.compaction` spans, then select the `anthropic.model_request` spans beneath them and take the model and token usage from there.